**A proxy token that keeps expiring**

Priya runs the network edge at a logistics company. Her team's Claude apps gateway, the self-hosted service between developers' Claude Code clients and the model provider, sits behind a proxy that turns away requests lacking a short-lived token in a custom header. A value pasted once goes stale, so she needs the token to renew without anyone touching it.

The Claude Code settings key `customHeadersHelper` fits this case. Priya points it at a script that prints the header, and Claude Code reruns that script to refresh the token:

```json
{
  "customHeadersHelper": "/usr/local/bin/gateway-headers.sh"
}
```

The key requires Claude Code v2.1.341 or later on each developer machine, so she checks the installed versions before the proxy rule goes live. Claude Desktop sessions connected through `bootstrapUrl` don't send the header.